**Q: Our Claude Code self-hosted runners are on v2.1.260 or later, and I'd heard sessions now get released gracefully at the `--kill-session-after-min` limit. One of ours was terminated anyway and lost its turn. How?**

Release only happens within the grace window, which is 15 minutes by default. If the session is still on the runner when that window ends, the runner terminates it and any running turn's work is lost. A session can stay that long when its turn is waiting on an approval that a non-MCP tool requested while that tool runs, or when its turn is waiting on an MCP server's `elicitation/create` request. You can change the window with `SELF_HOSTED_RUNNER_MAX_LIFETIME_GRACE_MS`, and the limit itself should sit above your longest expected session. Self-hosted environments are in public beta on Team and Enterprise plans.